An engineering manager is preparing a team offsite. Her company has a written list of principles, and her engineers say the list has little to do with how they build things. She wants a talk that connects what a company believes in to specific technical decisions.

The Code with Claude session "Making agentic workflows trustworthy and verifiable with a custom DSL" took that angle. It presented the architectural choices behind an agentic research assistant as "concrete instantiations of company values," in other words, as values given form in the system's design.

The architecture in question splits the work three ways: one component writes a plan in a custom Turing-incomplete programming language (one that cannot express every computation), another interprets the plan, and a "quiver of models" executes the concrete tasks. The manager can open the session's page on claude.com and use its "Watch recording" link to show the talk to her team.